An agent run through the Claude Agent SDK in a chat app like the Simple Chat App demo (`simple-chatapp` in anthropics/claude-agent-sdk-demos) can reach tools such as Bash, file system operations and web requests. Given that access, a production version gets better security isolation when the SDK lives in its own container or service. This step, isolating the Agent SDK, is one of the changes to consider before taking the demo's design to production.